**`access_policies` in Claude for M365**

`access_policies` is the configuration key for document-scoped control of the Claude for M365 add-ins, such as disabling a feature only on files that carry certain sensitivity labels. Use it instead of `disabled_features` when the rule depends on the document. A statement in `access_policies` that has no resource behaves exactly like `disabled_features`. Two setup wizard commands document both keys in full: `/claude-for-msft-365-install:manifest` and `/claude-for-msft-365-install:access-policies`.